**The delegation diligence loop**

The delegation diligence loop is a method for building confidence in an AI tool such as Claude for data analysis, by testing it against data you already understand. Identify an analytical task you do regularly and want to delegate, and find past data for which you completed the analysis. Work with the AI to reproduce what you did, evaluate what works and what doesn't, refine your approach and test again. A match with your known results means you can trust it for similar future tasks. Failure to match means the task shouldn't be delegated.